The workspace admin at a small publishing house wants to prepare Claude for the editors' public Slack channel. Nobody has invited Claude to it yet, so he is unsure how to find the channel or when his choices would start to count.

The place to look is Claude Tag's admin settings. A beta feature announced in the Claude changelog on Oct 20, 2026 lets him search there for any public channel, including one that Claude hasn't joined. He searches for the editors' channel and sets Claude up for it. One step remains, and it happens in Slack: the settings apply once someone adds Claude to the channel. An editor could do that days later, and the setup he prepared would apply from that point.